An integrations consultant is mapping a client's Claude Managed Agents agent. For each group of tools that comes from an MCP server, he wants to know which server it belongs to and how its tools are configured.

Anthropic's Terraform provider, in public beta, answers this through the `anthropic_beta_agent` data source:

```hcl
data "anthropic_beta_agent" "client" {
  agent_id = var.agent_id
}
```

Inside the `tools` list, an MCP toolset entry (`tools.mcp_toolset`) has three read-only attributes. `mcp_server_name` is a String. `default_config` is a nested attributes object that holds the resolved default configuration for all tools from the MCP server. `configs` is an attributes list whose items each have a `name`, an `enabled` flag and a `permission_policy`. He records the server from `mcp_server_name`, the defaults from `default_config`, and the named entries from `configs`.